`Session environment is not all plain assignments` is the message that `claude --debug` logs when the file at `CLAUDE_ENV_FILE`, where Claude Code hooks persist environment variables, has a line that isn't blank, a comment, or a plain assignment. Examples are `export PATH="$PATH:./node_modules/.bin"` with its unescaped `$PATH`, a `source` command, and the `$'...'` strings that `direnv export bash` prints. In that state PowerShell commands receive none of the variables, while Bash commands still receive all of them. Passing the variables to PowerShell commands requires v2.1.296 or later.